**Q: I'm writing a tool for the tool runner in the Anthropic C# SDK. As I understand it, `BetaToolError` is something my tool throws on purpose to report an error to the model, not an SDK failure. Have I got that right?**

You have. `BetaToolError` isn't a failure of the SDK. It is the signal a tool implementation throws so that the tool runner returns `is_error: true` content to the model. The tool runner lives in the `Anthropic.Helpers.Beta` namespace.

It is also deliberately outside the `AnthropicException` family, the base type for everything the SDK throws on its own behalf, so don't treat it as one of those exceptions. Throw it from your tool when the model should be told that the tool call ended in an error.